`allowed_callers` is an optional array found on several tool definitions in the Claude Messages API: the text editor tools (`text_editor_20250124`, `text_editor_20250429`, `text_editor_20250728`), the web search tool `web_search_20250305` and the web fetch tool `web_fetch_20250910`. Its elements are drawn from four permitted strings, which are `"direct"`, `"code_execution_20250825"`, `"code_execution_20260120"` and `"code_execution_20260521"`. One array can hold several of them.

```json
{
  "type": "web_search_20250305",
  "name": "web_search",
  "allowed_callers": ["direct", "code_execution_20260521"]
}
```